**An agent whose requests start 20 minutes apart**

Gaps of 5 to 60 minutes between requests can lead a Claude API agent to choose hour-long cache entries. If it caches with a system-prefix marker plus automatic caching, editing only the top-level field is a mistake. The marker would stay at its 5-minute default, leaving a 1-hour entry behind a shorter one, which breaks the longest-first ordering rule. Each of the two settings needs `ttl: "1h"`.

```json
{
  "system": [
    {"type": "text", "text": "<workflow rules>", "cache_control": {"type": "ephemeral", "ttl": "1h"}}
  ],
  "cache_control": {"type": "ephemeral", "ttl": "1h"}
}
```